On a Friday afternoon, a sales operations admin learns that one rep will be away next week and that a new hire should start receiving leads. Both changes concern who gets work.

The LeanData MCP, a Claude marketplace plugin that connects Claude to LeanData Orchestration and Scheduling, covers this kind of task for admins. Working with pools, the groups of reps among whom work is distributed, an admin can add or remove pool members, take a rep out of rotation, give a rep their turn back, and change a rep's share, count, or place.

For the absence, the admin writes a sentence like the plugin listing's own example: "Take Jordan out of rotation while she's on PTO next week." For the new hire, the admin asks Claude to add the person as a pool member. The listing says LeanData enforces the company's rules and permissions throughout.